**Q: I've always treated system content as something that only goes at the very start of a conversation. Does the Anthropic TypeScript SDK support it mid-conversation now?**

It has since late May 2026. Version 0.100.0 of the Anthropic TypeScript SDK (2026-05-28) added support for mid-conversation system blocks. The same release added the `usage.output_tokens_details` field and support for the `claude-opus-4-8` model.

A separate streaming change followed in version 0.106.0 (2026-06-24), when the client gained support for `system.message` streaming events. Mid-conversation system blocks and `usage.output_tokens_details` need 0.100.0 or later, while the `system.message` events need 0.106.0 or later.